**I've reviewed plenty of thin models over the years. How granular are revenue and the P&L supposed to be in the workbook that Anthropic's initiating-coverage skill builds?**

The skill sets row counts for both. In Task 2 of initiating-coverage, from the equity-research plugin in Anthropic's financial-services repository, the Revenue Model tab needs two breakdowns together: 20-30 rows by product and 15-20 rows by geography. One without the other falls short of the instructions.

The Income Statement tab is a full P&L (profit and loss statement) with 40-50 line items, and the skill says it should not be abbreviated. It spans 3-5 historical years and 5 projected years.